Henrik has signed in to his web server with the same key for many years. Claude Desktop now warns that Claude may stop connecting to the host, and **Details** shows `SSH key type ssh-dss (DSA)`. He is tempted to delete the old key and start fresh.

He should leave the DSA key where it is, including in his SSH agent, the program that holds loaded keys, because the agent may have his only copy. For this text or any error about DSA keys, the next step depends on one command:

```bash
ssh-add -l
```

If the output lists his DSA key, he adds an ECDSA key, a different key type, and installs it on the servers that he reaches with the DSA key. Otherwise, he follows the steps under **Details** in the warning or **View details** in the error. Afterward he quits and reopens Claude Desktop.